Two things change when you deploy your own build of an MCP tunnel image in Claude Enterprise, made so that it trusts a TLS-intercepting forward proxy's certificate authority (CA). First, keeping that image current becomes your responsibility. Second, it carries no signature from Anthropic. The cosign verification that you run before building therefore vouches for the published base images, `tunnel-gateway` and `tunnel-client`, and not for the copies in your registry.